**Our Sent account has piled up a lot of message templates over time, and half of them nobody touches anymore. Can Claude help me find them, see what variables they take, and clear out the dead ones?**

The Sent connector for Claude covers each of those steps. Claude can search your templates by name, by status or by category. It can fetch a template together with its variables, using either the template's ID or its name. It can also delete templates that are unused. The connector's template tools are `templates.list`, `templates.get`, `templates.get_by_name` and `templates.delete`.